**Why does my Claude Tag API repository update fail with `repository_read_only`? I only added a repo.**

Your request to the Claude Tag API (beta, Claude Enterprise organizations only) sent just `repositories`, which is the Bundle's write access list. One entry that you added covers a repository that the Bundle currently holds as read-only, so applying it would raise that access. The API refuses with status `400`.

Pick one of two fixes. To grant write access, send `read_only_repositories` in the same request alongside `repositories`. To leave the access read-only, remove the entries named in `error.details.repositories` from your list. An entry counts as added when a current read doesn't show it in the same list. The C# and Go SDKs spell the write list `Repositories`.